**Q: We pointed Claude for M365 at our own OpenTelemetry collector through the manifest. I expected sanitized traces but I'm seeing full prompts. Is that a bug?**

It is intended. A custom OpenTelemetry collector set in the manifest receives prompt content and tool inputs and outputs. The same is true of a collector set in the claude.ai admin console, in Entra ID claims, or by your bootstrap endpoint.

The sanitizing you expected is the allowlist filter, which removes every unlisted field from traces and logs sent to Anthropic. The path to these collectors skips that filter by design. A collector named in an administrator-managed settings document, such as the one the Enterprise Admin Console delivers, differs: it receives only the kinds of content that document selects.